To lint or format code for Anthropic's Computer Use Demo quickstart (`anthropics/claude-quickstarts`), a contributor runs one of two commands:

```bash
ruff check .   # linting
ruff format .  # formatting
```

Both belong to Ruff, and `ruff.toml` shows which rules are enabled. Type checking falls to a different tool, Pyright, whose configuration lives in `pyproject.toml`. Automated checks before commits come from the third tool that the contributing guidelines name, Pre-commit.